# Jumping between toolbar, canvas, and properties panel in a Claude deck or design

While editing a deck in Claude Slides or a design in Claude Design, you can jump from the slide or canvas to another editor area, like the properties panel or a toolbar, with a single shortcut. Going forward is F6, and adding Shift reverses the direction. The alternative form is Cmd+F6 on Mac or Ctrl+F6 on Windows, which also takes Shift for going backward and is useful in browsers that keep F6 for their own toolbars.